**Q: We've been making multi-clip creator-style ads with Seedance R2V in QuickDesign, and I like Sora's sound better. Can we just swap Sora 2 in for all of them?**

The QuickDesign skill, in the anthropics/claude-plugins-community repository, warns against that. It says not to use Sora 2 Image-to-Video (`sora2-i2v`) as a default substitute for Seedance R2V (Seedance 2.0 reference-to-video) on multi-segment UGC, which is user-generated-content style video built from several clips. Sora 2 generates a fresh voice on every call, so the speaker's voice character drifts across the cuts.

The skill also states that the `--reference-audio` option of Seedance R2V is currently the only way to lock voice character across multiple segments. Ads that need one consistent voice over several clips therefore stay on Seedance R2V.